`forward_user_identity` is an opt-in Claude apps gateway setting that Claude Code 2.1.233 (August 14, 2026) added for Anthropic upstreams. When turned on, it sends the identity of the signed-in user as headers. A proxy positioned behind the gateway can read those headers and attribute spend to each individual user.